Secrets and personally identifiable information should be kept out of the prefix used to narrow a memory listing in Terraform, since that prefix becomes visible in request URLs. The warning applies to `path_prefix`, the argument that limits results to memories whose path starts with a given value, on the `anthropic_beta_memories` data source of the Anthropic Terraform provider.

```hcl
data "anthropic_beta_memories" "projects" {
  memory_store_id = "memstore_..."
  path_prefix     = "/projects/" # appears in request URLs
}
```